A solo developer makes a study tool where students question a long course reader. Each request resends the same large text, and she is unsure which piece of the request she should mark for reuse.

She can leave that choice to the platform. Automatic caching is the recommended way to use Claude API prompt caching. Setting `cache_control: { type: "ephemeral" }` as a top-level parameter, beside `model` and `max_tokens`, caches the last cacheable block in the request without any marks on individual blocks.

In the TypeScript SDK, with `courseReader` holding the text:

```typescript
const response = await client.messages.create({
  model: "claude-opus-5-6",
  max_tokens: 16000,
  cache_control: { type: "ephemeral" }, // auto-caches the last cacheable block
  system: courseReader,
  messages: [{ role: "user", content: "Summarize the key points" }],
});
```

Caching is a prefix match, so she keeps the reader byte-identical between calls; a change invalidates everything after it.